"Can't we reuse the one our staff works in?" asks a developer at a survey-analysis company. Part of the company's customer traffic includes protected health information (PHI), so the PHI-free requests need a new home, and an organization for internal work already exists.

It can't be reused. When a company offers Enterprise Frontier Safeguards (EFS) to customers on Claude Platform and keeps PHI out of EFS, the PHI traffic stays in the current organization without EFS, and a second organization carries the rest. That second organization is set to **Customer use** and is separate from the company's internal organization.

How to get it depends on the Verification Portal. If the portal offers an organization for customer use, the developer creates or links the second organization there. If it doesn't, the company asks its Anthropic account team. Once the terms are accepted, EFS setup and customer onboarding happen in the second organization.